**Mid-rollback or steady state: does the version check come first?**

An operator halfway through rolling back, or halfway through upgrading, is exempt from the usual opening step for diagnosing self-hosted Claude Managed Agents. Everyone else begins by making sure that the deployment is on the latest release before pursuing other fixes. A team that can't use the self-hosted product at all yet has an earlier step to take, which is requesting access, and that request goes to the Anthropic account team.